**Clearing the invalid tool input schema error in Claude Code**

The invalid tool input schema error (a 400 on `tools.N.custom.input_schema`) clears when you remove or disable the MCP server that declares the faulty schema. Finding that server takes a step, since the error gives only the tool's position in the request's tool list. On Claude Code v2.1.216 or later, look through each server's log for a line that names a tool whose input schema would be rejected. When no log names one, disable the servers one at a time.